**Q: I'm writing TypeScript against the Claude Agent SDK and expected `SDKSystemMessage` to cover compaction and shutdown events as subtypes. It doesn't seem to. Where did they go?**

They are typed separately. In the TypeScript Claude Agent SDK (`@anthropic-ai/claude-agent-sdk`), `"init"`, which carries the run's session metadata, is the subtype that belongs to `SDKSystemMessage`. Each of the other system message subtypes gets a type of its own in the `SDKMessage` union:

- `"compact_boundary"`, which fires after compaction
- `"informational"`, used for plain-text status banners from the loop
- `"worker_shutting_down"`, sent when the host is exiting or Remote Control disconnected

A handler typed only for `SDKSystemMessage` therefore won't describe those three events. Write against the wider `SDKMessage` union when you need to handle them.